**Checklist: auditing the text you add to requests before a customer holds the EFS bucket**

Your platform adds text to a customer's requests before they reach Claude. If that customer will hold the bucket under Enterprise Frontier Safeguards (EFS), sort the added text by where it sits in the request, then check it against two kinds of exposure. The first is appearing in a Transcript, a readable copy of prompts and responses that the customer's team can open. The second is being inferred.

| Part of the exchange | In Transcripts on Claude Platform? |
|---|---|
| Claude's responses | Shown |
| Tool calls and their results | Shown |
| User messages, including text you add | Shown |
| System prompt | Left out |
| Tool definitions | Left out |
| MCP server definitions | Left out |
| Output schemas | Left out |

The omissions in this table are stated for Claude Platform.

**Check 1: user messages.** Instructions that your code prepends or appends to a user message are visible in any Transcript of that request.

**Check 2: tool results.** Read what your tools return, since results appear beside their calls.

**Check 3: the omitted parts.** Moving a secret from a user message into the system prompt doesn't make it safe. A customer who holds the bucket and sends requests might infer text you add, and that includes the system prompt, tool definitions, and tool results. The risk exists even when a request leads to no Safety Case, the item that the customer's team reviews. Remove secrets from all added text.

**Check 4: text you can't let the customer learn.** If your prompts must be kept from this customer, hold the bucket yourself.